**Which request broke the batch?**

There's no need to search a rejected Claude API batch by hand for the request that asked for server-side fallback (beta). The 400 message names it twice, once by position and once by ID. For a request at index 12 whose `custom_id` is `ticket-summary-13`, it reads:

```text
requests[12] (custom_id='ticket-summary-13'): The `fallbacks` parameter is not supported for batch requests.
```

Look the request up by `requests[12]` or by its `custom_id`, then delete its `fallbacks` field, since that field gets the entire batch rejected.